Paying for the prompt-cache write twice is the cost to avoid when a refused Claude request is retried on a different model. Safety classifiers on some models can decline a request, and Claude Platform can bill the retry as though the conversation had used the second model from its beginning. The name for this billing treatment is fallback credit.